**Q: I teach fifth-grade ELA. I assumed Claude pulls a standard's sub-skills from the Learning Commons Knowledge Graph at every grade when it differentiates a lesson. Does it?**

Not for fifth grade. In Anthropic's `k12-lesson-differentiation` skill, the call that returns learning components, meaning descriptions of a standard's sub-skills, is made for ELA only when the standard is K-2:

```
find_learning_components_from_standard(caseIdentifierUUID)
```

For those standards Claude takes up to 5 sub-skill descriptions. For grades 3 and up, the skill says that learning components are not yet available in the Knowledge Graph, so it tells Claude to skip the call and draft sub-skills from the standard statement. The sub-skills serve as a check that all learning components remain in scope across all three tiers (below, at and above proficiency level).